The system prompt is where Agent Skills render on the Claude Messages API, in a fixed order, which makes them part of the prompt caching prefix. An identical Skills list is a cache hit and a different one is a miss. Hold the list and its order constant, and pin custom versions, because under `"latest"` a new version that changes the Skill's description can invalidate the cached prefix. These two Python `container` values produce different prefixes:

```python
first = {
    "skills": [{"type": "anthropic", "skill_id": "xlsx", "version": "latest"}]
}

second = {
    "skills": [
        {"type": "anthropic", "skill_id": "xlsx", "version": "latest"},
        {"type": "anthropic", "skill_id": "pptx", "version": "latest"},
    ]
}
```